Archives and binary files each have their own handling in Claude Managed Agents (beta). For an archive such as `.zip` or `.tar.gz`, the agent can extract the contents using bash, the command-line shell. For a binary file, the agent can process it with appropriate tools. Both are supported file types, and both are mounted in the session's sandbox as read-only copies, like any other uploaded input.